**Finding slow hooks and large hook output in Claude Code**

Two questions about hooks became easier to answer with Claude Code 2.1.280, released September 22, 2026. To learn which command ran out of time when a UserPromptSubmit hook times out, read the timeout notice or the debug log, since the release made both name the hook command. To learn how large hook outputs were, and how many oversized ones were saved to a file, look at telemetry. Those values were added to the OpenTelemetry event named `hook_execution_complete`.